How long can a batch response from Claude Sonnet 5.6 be? It can't exceed the standard output limit, because this model has no extended batch output. Asking for more through `max_tokens` (Java and PHP: `maxTokens`; C# and Go: `MaxTokens`) produces an error from the Claude API. Developers coming from Claude Sonnet 5.5 may expect otherwise, since a beta header raises the limit for batch requests on that model. That header is `output-300k-2026-03-24`, and it has no effect on Claude Sonnet 5.6.